A complex job with several steps may call on more than one kind of expertise, and Claude can combine separate capabilities to complete it. Each capability is written one time and then used automatically, which cuts repeated work. Each can also be tailored to tasks in a particular domain, which specializes Claude. Composing capabilities, reducing repetition and specializing Claude are the three key benefits of Agent Skills, the modular packages of instructions and optional resources on Claude Platform.